The Microsoft Dataverse plugin is set up in two steps. The user first installs the plugin, then prompts the coding agent to "Connect to Dataverse". That prompt starts a one-time setup that does three things: it installs the Dataverse CLI, manages authentication, and registers the MCP (Model Context Protocol) server. Once the connection is in place, the user describes goals in plain English and the agent carries out the work.